Version 15.2 is the number to check when Zoom HD video fails in Safari, and the browser should be at that version or newer. The underlying problem in this case is lack of support for SharedArrayBuffer, the browser feature that sending 720p video requires. The partner-built Zoom plugin for Claude records this cause and fix in its HD video resolution guide under the issue "Safari HD not working".